A catering company's ordering agent on `claude-sonnet-5` pauses for a manager's approval before acting in the browser. The developer would like faster runs but fears that starting actions sooner would skip the approval step.

It won't. Early start is the SDK tool runner mode, turned on with `stream=True` and `run_tools_eagerly=True` (TypeScript: `stream: true`, `runToolsEagerly: true`), in which a toolset call can begin while the response streams. The browser toolset class, in beta in the Python and TypeScript SDKs, keeps its checks in front of each call: the URL policy, the file policy and the `confirm` approval callback are all called before the call runs.

Timing is what changes. The SDK can call `confirm` while Claude's response is still arriving, so the manager may see the prompt before the response is complete. After approval, a started call can't be taken back.